After rewriting the system prompt of a market-research agent, a developer scrolls through logs trying to judge by eye whether Claude now asks for several searches at once. Some turns look better, others don't, and he wants a number.

One metric verifies parallel tool use on the Claude Messages API: the average count of `tool_use` blocks per assistant message, where each such block is one tool call. Only messages containing at least one `tool_use` block enter the calculation, so plain-text answers don't drag the figure down. Add up the blocks in those messages and divide by how many such messages there are. The result should be greater than 1.0 if parallel calls are working. For example, six calls spread over four tool-calling messages give 1.5, while four calls over four messages give exactly 1.0, meaning none were parallel.